**Q: Our policy is to flag every beta dependency before release. For Claude tool calling in C#, I was told the whole thing counts as beta. True?**

Only part of it does. In the Anthropic C# SDK, tool use is supported via the Messages API, and there are non-beta tool types such as `ToolUseBlock` and `ToolResultBlockParam` for calls through `client.Messages.*`.

Two related pieces are beta and belong on your list if you use them. The first is `BetaToolRunner`, a helper for automatic tool execution loops. The second is the SDK's support for Managed Agents. To spot the runner in your codebase, search for the class name or for its namespace, which it shares with other beta helper utilities:

```csharp
using Anthropic.Helpers.Beta;
```